From a phone, a Claude Pro, Max, or Ultra subscriber can buy usage credits (the pay-as-you-go balance for use beyond the plan's limits) and set a spend limit in the Claude mobile apps, provided in-app purchases are available there. Having the balance topped up automatically when it runs low requires the web, since that feature, auto-reload, isn't offered in the mobile apps.